A real-estate agency wants a predictable price per session for its listing-research assistant on Claude Sonnet 5, even though agents get pulled away by phone calls mid-conversation.

The prompt cache duration controls how much those interruptions cost. Anthropic measured a 20-issue triage job on Claude Sonnet 5 on August 23, 2026, with cache reads at $0.20 USD per million tokens:

| Turns paused | 5-minute cache | 1-hour cache |
| --- | --- | --- |
| None | $0.60 | $0.70 |
| 5% | $0.69 | $0.70 |
| 10% | $0.99 | $0.71 |

The 1-hour setting barely moved, while the 5-minute setting was cheaper without pauses and far dearer at 10%. The near tie at 5% is not a general rule: that draw's pauses happened to fall on small prefixes, meaning little cached text had to be written again. For agents who are interrupted often, the 1-hour duration gives the steadier session cost.